**Debugging a bad run in Claude Managed Agents. Can I narrow events to one kind and one stretch of time, or must I pull everything?**

You can narrow them. On May 6, 2026, Claude Managed Agents (Anthropic's managed harness for running Claude as an autonomous agent) gained additional filtering and sorting options:

- Sessions could be filtered by status.
- Events could be filtered by type.
- Events could be filtered by creation time.

For a debugging job, the status filter helps you find the sessions worth inspecting, while the type and creation-time filters cut down the events you need to read. Keep the pairing straight: status was the filter announced for sessions, and type and creation time were the filters announced for events.